Someone who ran Opus 4.7 in fast mode lost that pairing on July 24, 2026, because Claude Code 2.1.219 dropped the model from fast mode. The two models that the `/fast` command covered after the change were Opus 5 and Opus 4.8. Developers moving from Opus 4.8 to Claude Opus 5 also gained a migration path in that version, delivered through the claude-api skill, whose default model became Claude Opus 5.